Fable 5 and Fable 5.2 are two Claude models at different points in their lifecycle on Claude Platform. Claude Fable 5.2 is the current Fable model. Claude Fable 5, whose Claude API ID is `claude-fable-5`, is the legacy one. Legacy here does not mean withdrawn, because Claude Fable 5 is still available. Anthropic does, however, tell developers who use it to consider migrating to Claude Fable 5.2.